Every feedback submission about the TRES Finance plugin for Claude Code is labeled `"plugin-feedback"`. Next to that fixed value goes a category tag from the set `"bug"`, `"feature"`, `"improvement"`, `"new-skill"`, `"mcp-issue"`, `"praise"` and `"general"`, with a skill name added if applicable. General feedback not tied to any skill would carry:

```
["plugin-feedback", "general"]
```

These values form the `tags` array that the `tres-request-skill-update` skill passes to the TRES MCP tool `save_ai_conversation_feedback`.